**Finding where to narrow inspection by job function**

The developer behind a language-learning company's prompt-screening server keeps a hand-written list of user groups to skip inside the server code. She would prefer that scoping lived in claude.ai.

Inference hooks, available only to Claude Enterprise organizations, hold prompts and tool calls until the company's AI security server returns an allow or deny verdict. They can be scoped by role. An Owner or Primary owner opens the Inference hooks settings page, under **Data and privacy** in **Organization settings**, and finds **Who is inspected**.

One switch, **Limit by role**, gates that entire section. Once it is turned on, the **Inspect** setting begins at **Everyone except excluded roles**, with excluded roles chosen beneath it. The other choice is **Only selected roles**, which restricts inspection to members who are set to **Custom roles** and assigned a chosen role.